**Q: My Claude API prompt has grown huge. Sometimes the output is great and sometimes it misses things. Is there a pattern for this?**

Yes, try a chaining workflow, which means splitting one big task into smaller steps that you send to Claude in sequence. Chaining is especially valuable in two cases: complex tasks, and long prompts that Claude struggles to handle consistently. Your situation sounds like the second.

Look at what the prompt asks for and separate it into focused steps that build on each other. If it asks Claude to write an article while following many style rules, for example, one request can produce the draft and a follow-up request can fix whichever rules the draft broke.